A contractor has finished work on a recycling company's pickup-route assistant, and the in-house developer wants a new tunnel token. She re-runs provisioning with exactly the arguments used at launch, which included a version value of `1`, and wonders why no rotation was triggered.

In MCP tunnels on Claude Platform (research preview), rotation through `setup init` is driven by `--token-version`. The flag is a change-detection string: a new value triggers token rotation on a re-run. It has no default, and both the Helm chart and the Compose example pass `1` as the initial value. Repeating `1` presents no change.

Supplying a different string, such as `2`, rotates the token:

```bash
docker compose run --rm setup init --api-url "$API_URL" \
  --output dir:/path --token-version 2
```

The next rotation requires another new value.